Hana, a QA tester at an online furniture store, is trying out a new feature that shows a customer's browser to a support agent. Her runs fail in different ways, and she wants to know where to look first for each one.

The feature is built on the Zoom Cobrowse SDK, and its get-started guide in the Zoom plugin pairs four test problems with a check:

| Problem | Check |
|---|---|
| The SDK doesn't load | Verify that the SDK Key in the CDN URL is correct |
| The PIN doesn't show | Look for errors in the browser console |
| The agent can't connect | Verify that the PIN is correct and the session is still active |
| The connection fails | Check that HTTPS is used, or a loopback host for development |

The SDK Key is the public credential in the script address, and the PIN is the code an agent enters to join.